Anneliese is a data engineer designing a table to hold role records from her company's Claude organization. She has been guessing at columns on a whiteboard and wants the actual list before she creates anything.

The list comes from the Claude API's Get Compliance Role endpoint, `GET /v1/compliance/organizations/{org_uuid}/roles/{role_id}`. It returns a role object with five fields: `id`, `created_at`, `description`, `name` and `updated_at`. A sample 200 response shows all of them:

```json
{
  "id": "rbac_role_01SGBg3kEnZrdsVR2QmyJbvD",
  "created_at": "2025-03-12T18:22:41.123456Z",
  "description": "Full administrative access to organization settings and members",
  "name": "Organization Admin",
  "updated_at": "2025-03-14T09:05:17.456789Z"
}
```

Five columns cover the object. `id`, `name` and `description` are strings, while `created_at` and `updated_at` are date-time strings that may be null, so Anneliese makes those two columns nullable.